**We're planning our rollout and I've sketched a wish list: tag individual chats, divide one project's bill between departments, cap spending per cost code, and tidy up names afterward. How much of that does Claude support?**

None of those four are in the project tags beta for Claude Enterprise. It doesn't include tags on a single chat or session, splitting spend across tags, spend limits by tag, or renaming tags or values.

What it does offer is reporting at the project level. An owner creates a tag such as `cost_code`, someone who can edit a project sets its value, and most spend in that project can then be viewed by tag. Since renaming isn't available, settle on names and values before you create them.